**Content blocks in the initial `tool_use` response (Claude Cookbook, Wolfram Alpha recipe)**

The initial response with stop reason `tool_use` in the Claude Cookbook Wolfram Alpha recipe (April 3, 2024; Python `anthropic` SDK; model set to `claude-haiku-5-5`) holds two content blocks in the printed runs. First comes a block of type `text`, in which Claude's reasoning appears between `<thinking>` tags. After it comes a block of type `tool_use`, which is the actual call to `wolfram_alpha`, the recipe's custom tool for querying Wolfram Alpha. A shortened form of the output:

```
[ContentBlock(text='<thinking>\n...\n</thinking>', type='text'),
 ContentBlockToolUse(id='toolu_011CkyJcwahqGaL513uFhdYJ', input={'search_query': 'square root of 1764'}, name='wolfram_alpha', type='tool_use')]
```